For opening URLs in a Zoom Virtual Agent integration, the Zoom plugin's troubleshooting page "Common Drift and Breaks" advises using `window.open` or DOM links (`target="_blank"`), along with native navigation handlers that are explicit. These take the place of an older route whose behavior, the page says, is unpredictable from one version to another. That older route is the legacy `openURL` command path, which the page treats as deprecated usage.